**`anthropic-version` or `anthropic_version`? I've seen both spellings in code that calls Claude on Google Cloud and figured one was a typo.**

Neither is a typo. Each spelling belongs to a different offering and goes in a different part of the request.

Claude Models on Google Cloud (Anthropic managed) follows the Claude API request format, so the API version travels as an HTTP header, spelled with a hyphen: `anthropic-version`.

Claude Models on Google Cloud (Google managed), which Google operates on Agent Platform, takes the API version as a field inside the request body, spelled with an underscore: `anthropic_version`.

When you port raw HTTP code from one offering to the other, change both the spelling and the placement: the hyphenated name is the header, and the underscored name is the body field.